**Service account keys follow the service account**

Service account keys on Claude Platform act as a service account (`svac_...`), which is a non-human identity in an organization. Their lifetime is tied to that identity and not to the person who created them. Removing the creator from the organization leaves the key working. Archiving the service account has the opposite effect: its keys stop working. The Admin API's service-account endpoints require an `org:admin` access token.